**I came across Hermoso Ad Research in the Claude marketplace. What is it for, and do I need to sign up for anything before I can use it?**

Hermoso Ad Research is a Claude marketplace plugin for studying the ads and posts that are already working in a market, whichever market you choose. You do need a Hermoso account, and that account is free to start. The plugin is read-only. Its work is research: identifying a brand's competitors, reading the ads they are running, searching organic social posts, breaking down video ads and checking ad copy against Meta's advertising standards.